**A `TaskCanceledException` bubbled out of my C# call to Claude, and nobody cancelled anything. Why isn't it an Anthropic exception?**

That's how the Claude C# SDK reports a client timeout, where the SDK stopped waiting: as .NET's own `TaskCanceledException` from `System.Threading.Tasks`. A connection that drops in mid-stream likewise raises .NET's `IOException` from `System.IO`. Neither is caught by `AnthropicException`, so each needs its own handler.

The SDK's classes cover the rest:

- `AnthropicApiException`: every error response
- `AnthropicSseException`: an error event in a stream
- `AnthropicServiceException`: both of the above
- `AnthropicIOException`: a connection failure before a response arrives
- `AnthropicException`: all four

Don't confuse `AnthropicIOException` with .NET's `IOException`. The first applies before a response, and the second applies once a stream has begun.